**Q: My app fetches a web page and feeds the text into a TypeScript Agent SDK session. I don't want it treated as something the user said, and some pages start with a slash. How should I send it?**

A: Send the fetched text as its own `SDKUserMessage`, separate from anything the user typed. Set `isSynthetic` to `true` and leave `origin`, the field that records a message's provenance, unset. Also set `client_composed` to `true`, so that text starting with `/` doesn't run as a command. The two flags look like this on the message:

```typescript
isSynthetic: true,
client_composed: true,
// origin left unset
```

The same approach applies to any text the user didn't write, including another agent's output that your application passes along.